**Halfway through an agent run I need to give Claude a new tool and maybe move to a different model. Is there an update call for a message thread?**

You make that change by starting a new thread. On a Claude API message thread (beta), `system` and `tools` are create-only fields, and `model` is a fixed field that must match the create request. Neither kind can be altered on a continue request.

Send the full conversation from your own copy in a request with `"thread": {"type": "create"}` and the new values, then continue from the `id` that comes back. One caution: if you change `system` or `tools` on a model with preserved thinking, leave the existing `thinking` and `redacted_thinking` blocks out, since the change makes them invalid.